**People keep telling me we need "AI governance" before we roll anything out. What does that actually consist of, and why bother?**

Anthropic's Enterprise AI Transformation Guide calls an AI governance framework a critical component of any enterprise AI transformation. Its reasoning is that such a framework enables innovation while managing risk, through carefully designed policies that balance protection with productivity. The guide names four critical components. Access controls settle who can use AI systems and what data they can access. Usage guidelines clarify acceptable applications and prohibit problematic ones. Quality standards set review requirements and accuracy thresholds. Compliance protocols ensure that AI use meets regulatory requirements in all relevant jurisdictions.